**Q: After attaching a Claude Tag Bundle, is there anything in the response I should save so I can undo it later?**

Save the `id`. Attaching a Bundle (a named set of access for Claude) returns a Bundle target, the record of that attachment, and its ID starts with `btgt_`. To detach, you supply two IDs: the target's and the Bundle's own `capp_` ID. For a Slack channel, the Claude Tag API, in beta for Claude Enterprise organizations only, also returns `type`, `slack_channel_id`, and `created_at`:

```json
{
  "type": "slack_channel",
  "id": "btgt_011CZkZpBv9yQd6wKhAr8MnU1CZkZwPd5fSj8tMxUr3ZcH",
  "slack_channel_id": "slch_011CZkZmRt4vNq8sHbYw2KdX",
  "created_at": "2026-10-19T16:21:44Z"
}
```